More robust search in a retrieval-augmented generation (RAG) pipeline comes from having two strengths at once: embeddings that capture meaning and keyword matching that is precise about exact terms. Semantic search supplies the first, and lexical search with the BM25 (Best Match 25) algorithm supplies the second. After each system works independently, the Claude Academy course "Claude with Amazon Bedrock" names merging their results as the next step, which creates the hybrid approach.